A handoff between two people gets storage ready on Claude Platform on AWS. The first, a cloud admin, produces the Amazon S3 bucket and a key and opens access to Anthropic, all by running one file that the Claude Console supplies. The second, an Organization Admin, works inside the Claude Console to connect the bucket and attach any key. Together they prepare the cloud resources for Enterprise Frontier Safeguards, which is in beta.